**Q: Our current supplier caused the quality problem that kicked off this sourcing exercise. Where does Claude for Manufacturing get its candidates, and does that supplier get dropped?**

The supplier-quote-request skill builds its candidate list from the existing qualified suppliers for the commodity, taken from the ERP vendor records, and includes the current supplier for comparison. When the trigger was a supplier-caused flag, as in your case, the implicated supplier stays on the list and is clearly marked. The skill gives two reasons for keeping it there. The buyer needs to see the incumbent's price next to the alternates, and sometimes the answer turns out to be a corrective action with the incumbent rather than a switch to someone else.